Hosted on Azure and Hosted on Anthropic are the two hosting options for Claude in Microsoft Foundry. They share some data handling rules. Anthropic's data use terms apply to calls under either option. Legacy zero data retention (Legacy ZDR), a data handling arrangement that Anthropic offers, is also available under both, but only to eligible customers, on request, and subject to Anthropic's approval.